**Worked example: choosing one model for a browser agent on two clouds**

A team builds an agent that fills in web forms with Claude's browser use tool, which lets Claude read and click through pages in a browser the team operates. The agent will call the Messages API on two platforms, Amazon Bedrock (bedrock-runtime) and Microsoft Foundry (hosted on Azure), and the team wants the same model on both.

**Step 1: write down the bedrock-runtime models.** Browser use is available there with Claude Fable 5.2, Claude Fable 5.1, Claude Fable 5, Claude Mythos 5.2, Claude Mythos 5.1, Claude Opus 5.6, Claude Opus 5.5, Claude Opus 5, Claude Opus 4.8, Claude Sonnet 5.6, Claude Sonnet 5.5, Claude Sonnet 5 and Claude Haiku 5.5.

**Step 2: write down the Azure-hosted Foundry models.** This list is shorter: Claude Haiku 5.5, Claude Sonnet 5, Claude Sonnet 5.5, Claude Sonnet 5.6, Claude Opus 4.8, Claude Opus 5 and Claude Opus 5.5.

**Step 3: test the candidates.**

- Claude Opus 5.6 appears on bedrock-runtime but not on Azure-hosted Foundry, so it is out.
- Claude Fable 5.2 is out as well, because Azure-hosted Foundry lists no Fable model for browser use.
- Claude Mythos 5.2 and Claude Mythos 5.1 are on bedrock-runtime, but Azure-hosted Foundry has no Mythos entry.
- Claude Mythos 5 fails on both sides, since even bedrock-runtime leaves it off.
- Claude Opus 5.5 and Claude Sonnet 5.6 each appear on both lists.

**Result.** All seven Azure-hosted Foundry models are also on the bedrock-runtime list, so the shared set is those seven. The team picks Claude Sonnet 5.6 and uses it on both platforms.